**Claude Code used to move on by itself if I ignored one of its question dialogs. I came back from lunch today and it was still sitting there waiting for me. Is that intended?**

Yes. Those prompts are `AskUserQuestion` dialogs, in which Claude asks you something during a session. Claude Code 2.1.200, released July 3, 2026, changed them so that they no longer auto-continued by default, which is why the dialog waited for your answer.

The same release made the timeout opt-in. If you want an unanswered dialog to time out while you are away, open `/config` and opt into the idle timeout there. Leave it off if you prefer that Claude hold for your reply.